**Q: Do I have to parse the text of an MCP tool result to get usable data in my Python app?**

Check `structured_content` first. In the Python MCP (Model Context Protocol) SDK, the result that `call_tool` returns has a `structured_content` attribute, which holds data your application can use directly. The Python MCP client tutorial shows a small use of it: when the value is a list, the client tells the user how many items the tool returned.

```python
# structured_content is data the application can use directly.
if isinstance(result.structured_content, list):
    final_text.append(f"[{tool_use.name} returned {len(result.structured_content)} items]")
```

In this snippet `result` is the tool result, `tool_use` is Claude's request for the call, and `final_text` collects the lines printed to the user. The `isinstance` test means no count is reported when the value isn't a list.